A developer on a finance team wants to read her company's organization-wide TRES Finance configuration and is searching for an ID to pass along so that the right company is returned.

No org ID is needed. According to the tres-settings-management skill in the TRES Finance plugin for Claude Code, the organization is resolved from the auth token. Organization settings are read through the TRES MCP GraphQL API with this query structure:

```graphql
query {
  admin {
    orgName
    organizationSettings {
      # include only the fields relevant to the user's question
    }
  }
}
```

The skill tells Claude never to request all fields at once and to pick the category relevant to the question. A question about how gains are calculated falls under Cost Basis, so a field such as `costBasisStrategy` goes inside `organizationSettings`. If field names are uncertain, `introspect("OrganizationSettingsObjectType")` discovers the available ones.